**The hill-climbing loop and its two fixed rules**

The hill-climbing loop improves a Claude-powered app against a fixed eval through repeated rounds. Every round has four stages in order: analyze, apply, run, record. Two rules are non-negotiable for the whole loop. First, only transcripts from the train split, the cases set aside for reading, are ever read. Second, neither the eval set nor the budget changes without going back to the app's owner for approval.